**Q: The Pipe17 connector for Claude is read-only, isn't it? I assumed it only answers questions about orders.**

A: No, it can change data too. Besides reading your account in Pipe17, the order management system, the connector lets Claude create sales orders, update orders, cancel orders and record fulfillments. Cancellation comes with a checkpoint. According to the connector's Claude marketplace listing, a cancellation begins with a summary of what will change, and Claude asks you to confirm before going ahead. The listing describes that summary-and-confirm step specifically for cancellations. For any of these actions, Claude is acting as the Pipe17 user you signed in with.